# `container`, `output_config` and `metadata` in a Message Batch request

`container`, `output_config` and `metadata` are optional fields in the `params` of a request sent to `POST /v1/messages/batches` in the Claude Message Batches API. `container` is a container identifier for reuse across requests. `output_config` holds configuration options for the model's output, such as the output format. `metadata` is an object describing metadata about the request.